A collaboration tools lead at a retail group looks after several Slack workspaces connected through Slack Enterprise Grid. She wants to see how Terraform describes a Claude setting whose origin is a channel under a different workspace.

The Anthropic Terraform provider, in public beta, covers this in the `sources` schema of the `anthropic_beta_claude_tag_slack_workspace` resource, which reports the settings level each setting comes from. The level she needs is `slack_grid_channel`. Under `enabled`, `environment_id` or `guest_policy`, it has exactly one read-only attribute, `slack`, which holds Slack's own identifiers for the channel under that other workspace:

```
sources.enabled.slack_grid_channel.slack
sources.environment_id.slack_grid_channel.slack
sources.guest_policy.slack_grid_channel.slack
```

This level differs from `slack_channel`, which exposes a `slack_channel_id` starting with `slch_`. For a `slack_grid_channel`, she looks one step deeper, inside `slack`, for `channel_id` and `workspace_id`.